An engineering manager's approval console at a robotics company needs Yes and No buttons for staff who want a higher Claude Enterprise cap. The developer searches each request for the figure the person asked for and finds none.

In the Spend Limits API, an increase request carries no requested amount. The approver supplies the new cap, and approval writes a per-user limit at that value. With the Python SDK:

```python
client = anthropic.Anthropic()

increase_request = client.beta.organization.spend_limits.increase_requests.approve(
    "slir_01AbCdEfGhIjKlMnOpQrSt", amount="75000", suppress_notification=True
)
```

Amounts are strings in minor units, so `"75000"` is $750 in USD. The Yes button therefore needs an amount field. The No button calls `POST /v1/organizations/spend_limit_increase_requests/{id}/deny` with the same request ID. Both actions require an Enterprise Admin API key with `write:spend_limits`, and the API is limited to Claude Enterprise organizations.